# Runbook: moving MCP tunnel pods to a dedicated node pool

Use this runbook for a Helm install of the Claude Enterprise MCP tunnel stack when the target nodes are tainted and the cluster blocks egress by default.

**1. Place the pods.** Set `tolerations` in `values.yaml` for the tainted nodes. Add `nodeSelector` as well if the pods must stay on those nodes.

**2. Confirm egress for the supporting pods.** Under default-deny egress, you write these rules yourself. Match the pods on their `app.kubernetes.io/component` label.

- `setup`: allow DNS, the Kubernetes API server, and one of two paths outward, either `api.anthropic.com` on port 443 or your forward proxy.
- `cert-renew`: allow DNS and the Kubernetes API server.

**3. Choose the drain time.** When a tunnel client stops, it gives open calls `gateway.drainSeconds` to finish. Leave the value unset for 60 seconds, or raise it as far as 300.

**4. Check the tunnel client limit.** If you must run at the limit, have the rollout stop an old pod first and start its replacement afterward. Put `strategy` under the `gateway` key that you already have:

```yaml
gateway:
  drainSeconds: 180
  strategy:
    type: RollingUpdate
    rollingUpdate: {maxSurge: 0, maxUnavailable: 1}
```

**5. Count your replicas before continuing.** One replica combined with the strategy in step 4 means an outage. The cluster has no connection while the rollout runs, and it remains disconnected if the new pod can't connect. For that reason, recheck steps 1 and 2 first.

**6. Apply the change.**